A game studio has two agents, a build helper on a Claude 4-generation model and a lightweight triage bot on a Haiku model. Both stall while waiting on slow test runs, and the studio wonders whether it must change model families to stop that.

Async tools in Claude Managed Agents, in beta, let an agent carry on while its tool calls run. Among Claude 4-generation models, only Claude Opus 4.8 is listed as supported. Among Haiku models, only Claude Haiku 5.5 is. Both appear on all three platforms: the Claude API, Claude Models on Google Cloud (Anthropic managed), and Claude Platform on AWS.

So the build helper should use `claude-opus-4-8` and the triage bot `claude-haiku-5-5`, unless the studio picks another listed model. Each session is created with `async_tools` set to `{"type": "enabled"}`, under the `managed-agents-2026-04-01` beta header.